**Finding reasoning lost with no error**

Successful Claude API responses don't guarantee that earlier reasoning reached the model. On `claude-opus-5-6` and other models with preserved thinking, it can vanish quietly when your code never returns it, when a conversation changes model or account, in a batch item, or under `prefix_mismatch_behavior: "drop_block"`. Never returning it is caught only by checking request bodies for `thinking` blocks, because nothing gets recorded for that case. Every other cause produces an entry in `input_transformations`, provided the request carries the beta value `thinking-binding-controls-2026-08-01` in its `anthropic-beta` header.